Because feed URLs change, a stored list of them is not to be trusted. For that reason the address for a state attorney general, the CPPA (California), an EU DPA, a sector-specific regulator or a non-US regulator comes from the user or from the agency's own website. Some regulators have no known free feed; such a case is flagged, the user is asked about their current tracking method, and manual entry (pasting items in) is recorded as the fallback. These are the instructions in Part 4 of the cold-start-interview skill in Anthropic's regulatory-legal plugin (claude-for-legal repository).